Power users of a meeting-summary app keep asking for a settings box where they can tell Claude how to behave. The product manager proposes hiding it under an "Advanced" tab, switched off by default, along with toggles for which tools Claude may use. The app is currently treated as a non-promptable offering, a Claude Platform classification that depends on limits the product enforces.

The proposal conflicts with a guardrail that limits instructions: write every instruction yourself. End customers shouldn't be able to change the system prompt, choose Claude's tools, or add "custom instructions," even as an option. Making the box optional or hard to find doesn't satisfy the guardrail.

To follow it, the developer leaves out the box and the tool toggles, keeps the system prompt in the team's hands, and sets Claude's tools in the product's own code.